A Claude Tag routine that was set up in a Slack channel no longer runs there once the channel is shared with another company, and Claude won't create a new one. Requests to publish an artifact (a web page hosted on claude.ai), search the workspace, read a different channel, or look up a person or channel also go unfulfilled. These limits hold because sharing with another company makes the channel a Slack Connect channel.